**I copied Anthropic's curl example for listing work items, which uses `$ANTHROPIC_API_KEY`, put my Claude API key in it, and the request was refused. Isn't the API key what it wants?**

No. The beta List Work Items endpoint of the Claude API, `GET /v1/environments/{environment_id}/work`, rejects Claude API keys. What it accepts is the environment key, sent as a bearer token in the `Authorization` header. The variable name in that example is misleading, because the value behind `$ANTHROPIC_API_KEY` has to be your environment key.

```
Authorization: Bearer <environment key>
```

Swap the value and leave the header format as it is. One exception applies: on Claude Platform on AWS and on Claude Models on Google Cloud (Anthropic managed), neither key is used for this call, and the platform's credentials take their place.